Web Client View and Web Component View are the two web integration modes of the Zoom Meeting SDK named in the Meeting SDK 5-Minute Preflight Runbook, part of the partner-built Zoom plugin in Anthropic's knowledge-work-plugins repository. Client View is loaded from a CDN and used through the global `ZoomMtg`. Component View comes from npm and is used through `ZoomMtgEmbedded`. The runbook's first check is to confirm which mode the app uses, and it says not to mix APIs between the two.